**Q: A default `pptxgenjs` slide is 13.3 inches wide, right? Shapes I put on the right-hand side keep disappearing.**

It isn't, and that explains the missing shapes. According to Anthropic's `pptx` skill in the anthropics/skills repository, the default `pptxgenjs` canvas is `LAYOUT_16x9`, which measures 10" × 5.625". The 13.3-inch width belongs to `LAYOUT_WIDE`, which is 13.3" × 7.5".

The library writes coordinates past the edge as given and does not clamp them, so a shape positioned beyond the canvas simply isn't on the slide. The skill's rule is to set `pres.layout` before adding any slides. If your coordinates assume a 13.3-inch width, `LAYOUT_WIDE` is the layout that matches them.